A property manager receives a spreadsheet by email from a contractor she has never dealt with. Her habit is to open any new file and ask Claude, in the Excel sidebar, to summarize it and clean it up.

With this file she should hold back. Claude for Excel, the add-in that brings Claude into Excel, should only be used with trusted spreadsheets. A file from an external source can contain hidden instructions, known as prompt injections, that manipulate the add-in into extracting data, modifying records or performing destructive actions.

The add-in asks for confirmation before it runs an operation that is risky, and those confirmations deserve careful review, especially for files from external sources. The basic rule still stands: if she does not trust the contractor's spreadsheet, she should not use Claude for Excel with it.